**Q: Can I generate a Linked billing approval URL once per customer and cache it behind the button?**

No. The `request_uri` in that URL works once and expires after 10 minutes, so a cached link stops working. In Claude Platform's Linked billing beta, send a new pushed authorization request to `auth.claude.com` for each click. Take the `request_uri` from its response and redirect the browser to `https://auth.claude.com/oauth/authorize`, with your `client_id` and that `request_uri` as query parameters. In Python, where `response` is the pushed authorization response:

```python
from urllib.parse import urlencode

query = {"client_id": CLIENT_ID, "request_uri": response.json()["request_uri"]}
approval_url = f"https://auth.claude.com/oauth/authorize?{urlencode(query)}"
```